Marco, a QA tester, never connected a Claude account. He asked Claude in a Slack DM to work through a long list of bug reports, and it finished. His next message got a prompt to connect an account instead of an answer.

This is how Claude Tag enforces its limits on one-to-one DMs from members without a Claude account: 7 days, $50 of usage (or the **Default spend limit** if lower), or 50 sessions per member. Claude checks the limits when each message arrives, so work already running when a limit is reached can finish past it. Admins should expect that a member's usage can end up beyond a limit for this reason.

After a member reaches a limit, their next DM gets the prompt Marco saw. Once he connects, his DMs run on his own Claude account and bill to his own seat rather than the organization's usage balance.